A data analyst has an agent export a large report from a desktop accounting tool, and the export takes a while to finish. She wants to know how a pause is expressed and how long a single pause may last.

The computer toolset in the Claude Messages API includes a `wait` action. Its input, `ComputerWaitInput`, waits for a specified duration, given in the `duration` field as a number of seconds. The maximum is 300, which is five minutes, so a ten-minute value of 600 is over the limit for one call. In a `tool_use` block the action has `name: "wait"` and `toolset_name: "computer"`. An input for a two-minute pause looks like this:

```json
{ "duration": 120 }
```